Security setting changes are one of three activity groups that the Compliance API Activity Feed copies from the parent organization's record to linked organizations. The group consists of `org_sso_toggled`, `org_domain_sso_enforcement_updated`, `org_connector_domain_guard_updated`, and `org_compliance_api_settings_updated`. Every organization that the setting applies to receives a copy, meaning a separate entry with its own `id`. There is one exception: when the change was made on a particular organization's settings page, that organization holds the original activity and gets no copy.